**Q: I'm adding context to my chunks with Claude before embedding them. How do I tell how much of my input came from the prompt cache?**

Sum three usage fields across all responses. The Python `ContextualVectorDB` class in the Claude Cookbook contextual retrieval guide (September 13, 2024) accumulates `usage.input_tokens` (uncached input), `usage.cache_read_input_tokens` and `usage.cache_creation_input_tokens` from each Claude API response. It divides cache reads by the total of all three, multiplies by 100, and returns 0 when the total is zero:

```python
token_counts["input"] += usage.input_tokens
token_counts["cache_read"] += usage.cache_read_input_tokens
token_counts["cache_creation"] += usage.cache_creation_input_tokens

total_tokens = (
    token_counts["input"]
    + token_counts["cache_read"]
    + token_counts["cache_creation"]
)
savings_percentage = (
    (token_counts["cache_read"] / total_tokens) * 100 if total_tokens > 0 else 0
)
```

The result is the percentage of all input tokens that were read from cache.